**Tracking portfolio companies against plan**

Monthly and quarterly financial packages, delivered as Excel or PDF files, hold the numbers needed to see whether a portfolio company is on plan. Pulling the key performance indicators (KPIs) out of those packages, flagging where results vary from budget and producing summary dashboards are all handled by one skill. In the Valuation Reviewer plugin, listed in the Claude marketplace on claude.com, that skill is `portfolio-monitoring`.